A developer using Claude Code sometimes wants to drop the messages exchanged so far and continue with a reset context instead of carrying the earlier discussion forward. Claude Code has a single command that does both things, wiping the conversation history and resetting the context. That command is `/clear`, typed as shown here:

```
/clear
```